The credit metric formulas in the 3-statement-model skill's `formulas.md`, part of Anthropic's anthropics/financial-services repository, define two debt measures and build leverage and coverage ratios on them. IS marks inputs taken from the income statement, and EBITDA is earnings before interest, taxes, depreciation and amortization.

```
Total Debt            = Current Portion of Debt + Long-Term Debt
Net Debt              = Total Debt - Cash
Total Debt / EBITDA   = Total Debt / EBITDA (from IS)
Net Debt / EBITDA     = Net Debt / EBITDA (from IS)
Interest Coverage     = EBITDA / Interest Expense (from IS)
Net Int Exp % Debt    = Net Interest Expense / Long-Term Debt
Debt / Total Cap      = Total Debt / (Total Debt + Total Equity)
Debt / Equity         = Total Debt / Total Equity
```